Gustavo's prototype for tracking a property management firm's Zoom meetings works in a demo. Now his manager asks what happens when credentials need renewing, a request fails, or many notifications arrive together, and the basic walkthrough he followed leaves those topics to other files.

That walkthrough is the meeting-details-with-events guide in the partner-built Zoom plugin for Claude, in the anthropics/knowledge-work-plugins repository. It names these concerns as implementation-heavy orchestration patterns: token refresh locks, retries, queue-based webhook handling, and circuit-breaker and reconciliation fallbacks. It leaves them to separate reference files in the plugin and links three:

- `../references/automatic-skill-chaining-rest-webhooks.md`
- `../references/meeting-webhooks-oauth-refresh-orchestration.md`
- `../references/distributed-meeting-fallback-architecture.md`

Gustavo keeps the guide for the core flow, a REST lookup followed by webhook events, and opens those three files for the orchestration work.